**Making a channel follow only the shared Claude instructions**

*Q: New to this. One Slack channel has extra instructions for Claude that someone added long ago. I want it to behave by the shared ones alone. Is there a delete call in the Python SDK?*

Use the ordinary update method and pass `None` for `instructions`. In the Claude Tag API (beta, available to Claude Enterprise organizations only), a null value clears a setting so that the channel inherits again:

```python
client = anthropic.Anthropic()

channel = client.beta.organization.claude_tag.slack_channels.update(
    "slch_011CZkZmRt4vNq8sHbYw2KdX",
    settings={"instructions": None},
)

print(channel.settings.instructions)
```

Afterward the returned channel has no instructions, and only the inherited ones apply to Claude there. Leaving `instructions` out of the request wouldn't achieve this, because an omitted setting keeps its value.